**Q: My Claude Agent SDK code treats `subtype == "success"` as "task done" and prints `result`. Yesterday it printed a rate limit error. Is that a bug?**

That is the expected behavior. `success` only means the loop ended. When the loop ends on a failed API request, such as a failed sign-in or a rate limit, the subtype is still `success`, but `is_error` is `true`. The `result` field then holds the error text, which can be empty.

Check both `subtype` and `is_error` on the `ResultMessage` before reading `result`. The `subtype` check is needed because `result`, which normally contains the final text output, is present only on the `success` variant and not on any of the error subtypes.